Choosing a model for a Claude Managed Agents application that shows replies as they are generated means picking from a set list. The 4-series options are `claude-opus-4-8`, `claude-opus-4-7`, `claude-opus-4-6`, `claude-sonnet-4-6`, `claude-opus-4-5-20251101` and `claude-haiku-4-5-20251001`. The 5-series options are `claude-fable-5-2`, `claude-mythos-5-2`, `claude-fable-5-1`, `claude-mythos-5-1`, `claude-fable-5`, `claude-mythos-5`, `claude-opus-5-6`, `claude-opus-5-5`, `claude-opus-5`, `claude-sonnet-5-6`, `claude-sonnet-5-5`, `claude-sonnet-5` and `claude-haiku-5-5`. The remaining entry is `claude-mythos-preview`. All of these models support event deltas, the beta live-preview feature.